The `business_hour` resource names the Zoom Contact Center OAuth scopes for creating, getting, updating and deleting business hours in the Zoom plugin's granular scopes reference. Creation, for example, uses `contact_center:write:business_hour:admin`, and the `read`, `update` and `delete` actions follow the same form. Three list endpoints have their own resources: `contact_center:read:list_business_hours:admin` lists business hours, `contact_center:read:business_hours_queue:admin` lists their queues and `contact_center:read:business_hours_flow:admin` lists their flows.